A speechwriting service reads the first item of each response's `content` array, and one long keynote crashes it with an index error. The array is empty, although text was streaming a moment earlier.

This is possible in the last response of a turn that uses Resumable Messages, the Claude API beta (header `resumption-2026-10-08`) for continuing a long response across requests. `content` holds complete blocks only. When the response stops inside a block, that block is left out, and `content` can be empty.

The unfinished output is still readable. Take it from `incomplete_content` or from the stream events of that block, and show it to the client. The exception is a `refusal` stop, where it isn't shown. An item looks like this:

```json
"incomplete_content": [{ "type": "incomplete_text", "text": "An ind", "citations": null }]
```

These items are for information only, so don't send them back in `messages`.